**Q: I'm new to Zoom's Server-to-Server OAuth. How does the WebSocket example in the Zoom plugin get its access token?**

The example, from the Zoom plugin guide "Retrieve Meeting Details and Subscribe to Events," sends a POST to `https://zoom.us/oauth/token`. The body is form-encoded (`Content-Type: application/x-www-form-urlencoded`) and carries `grant_type=account_credentials` along with `account_id`. The `Authorization` header is `Basic` followed by the base64 encoding of the client ID and client secret joined by a colon. The token comes back in the response's `access_token` field.

```javascript
async function getAccessToken() {
  const credentials = Buffer.from(
    `${process.env.ZOOM_CLIENT_ID}:${process.env.ZOOM_CLIENT_SECRET}`
  ).toString('base64');

  const response = await axios.post(
    'https://zoom.us/oauth/token',
    new URLSearchParams({
      grant_type: 'account_credentials',
      account_id: process.env.ZOOM_ACCOUNT_ID
    }),
    {
      headers: {
        'Authorization': `Basic ${credentials}`,
        'Content-Type': 'application/x-www-form-urlencoded'
      }
    }
  );

  return response.data.access_token;
}
```